Each player in a trivia-coaching app has one ongoing conversation, which the developer keeps in a Claude API message thread. The thread is stored on the player's profile and reused indefinitely. After one question is declined, the developer needs to decide where that player's next message should go.

The rule for message threads is to start another thread after a refusal, which is a 200 response with `stop_reason: "refusal"`. The app should check the stop reason on each response and, on a refusal, create another thread and update the player's profile to point at it. An app that uses the SDK's thread helper doesn't need to write this step, because the helper starts the other thread automatically.

There is an exception for a declined summary, where safeguards refuse the compaction call that condenses a conversation. The start-another-thread rule shouldn't be applied blindly to that case.